**Q: Sui and Aptos addresses start with `0x` too. Same check as Ethereum in tres-wallets-upload?**

No, the lengths differ. The `tres-wallets-upload` skill, part of the TRES Finance plugin for Claude Code, gives EVM chains one regex and SUI and APTOS another:

```
EVM chains:  ^0x[0-9a-fA-F]{40}$
SUI, APTOS:  ^0x[0-9a-fA-F]{62,64}$
```

An EVM address needs exactly 40 hex characters after `0x`, while a SUI or APTOS address needs 62 to 64. The EVM rule is listed for ETHEREUM, BNB, POLYGON, AVALANCHE_*, ARBITRUM, OPTIMISM, BASE, FANTOM, MOONBEAM and other EVM chains. Claude is told to apply these address-format rules to on-chain wallets only and to skip them for exchanges.